**Q: I'm building a system that has to create a huge number of Zoom meetings. Does Anthropic's knowledge-work-plugins repo have anything for that?**

Yes. The Zoom plugin, a partner-built Claude plugin in Anthropic's knowledge-work-plugins GitHub repository, includes a use case called "High-Volume Meeting Platform." It covers the design of a distributed system that creates large numbers of Zoom meetings and keeps meeting state accurate under three kinds of trouble: retries, webhook delay and partial outages. You'll find it at `partner-built/zoom-plugin/skills/general/use-cases/high-volume-meeting-platform.md`. The document lists the skills it needs, summarizes an architecture, sets out five core rules, pairs specific failures with fallbacks, and says when the pattern is the one to use.